About a month after setting up his test Mac, an automation consultant is surprised by a system prompt about screen capture that he remembers answering before. He had already given his terminal permission to record the screen and wonders whether something broke.

He is running the computer-use-best-practices quickstart from Anthropic's anthropics/claude-quickstarts repository, and the prompt is expected. On macOS 15 (Sequoia) and later, a separate "bypass the system private window picker" dialog appears the first time the agent takes a screenshot and roughly once a month thereafter. It is a macOS-level reauthorization for legacy screen-capture APIs. It is independent of the Screen Recording toggle in System Settings → Privacy & Security, which explains why it appears even though that permission is granted. The consultant clicks Allow.